Each morning Olek's company gateway is sluggish, and it takes around eight seconds to return its list of models. He has already set `CLAUDE_CODE_ENABLE_GATEWAY_MODEL_DISCOVERY`, which turns on gateway model discovery, the request Claude Code makes to `/v1/models` at startup. He wants Claude Code to wait longer for the reply.

That request has a default timeout of `3000` milliseconds, or three seconds. In Claude Code v2.1.269 or later, `CLAUDE_CODE_GATEWAY_MODEL_DISCOVERY_TIMEOUT_MS` changes it. Ten seconds covers Olek's gateway:

```bash
export CLAUDE_CODE_GATEWAY_MODEL_DISCOVERY_TIMEOUT_MS=10000
claude
```

The value has to be written in plain digits. A value of `0`, a negative number, or another spelling such as `10s` leaves the default of `3000` in place, so `0` does not remove the timeout.